**Q: I'd like my teammates to see our plant setup in Claude for Manufacturing. Am I right that sharing that page won't show them our rates?**

Yes. The `Plant setup: <company>` page holds only the `## Plant context` block, which is the plant profile. It contains no rate values, so it can be shared with teammates. The plugin's script enforces the split: the `render` command of `plant_setup.py` refuses a rate value in the setup file.

Rates have their own page, `Plant rates: <company>`. It holds the `## Plant rates` block, which records each rate's value, its state, who gave it and when. The readable view of that page shows states only, and the page stays private.